An endpoint administrator at a software company tests two laptops running Claude Desktop on third-party (3P). On each she sends a prompt like `Run this command: echo laptop1-capture-check`, using a different name per laptop, and searches the collector's stored log files for it. The first laptop yields a `prompt` line but no `tool_input` line, though she set both categories. After the second test, the files gain nothing at all.

The two symptoms have different remedies. When the line for a category she set is missing (`prompt` for `userPrompts`, `tool_input` for `toolDetails`), she checks `otlpContentCapture`, the key that selects captured content, restarts Claude Desktop, and runs the check again under a new name.

When the files gain no records, she checks `otlpEndpoint`, which should hold the base address of the collector's OTLP/HTTP receiver, and reads the OpenTelemetry Collector's own log.